Sofia finishes a build session for her event-planning agent late on a Friday. Chat posting is faked for now. She expects that by next month she'll have forgotten what was faked and what it takes to make it real.

Anthropic's launch-your-agent skill, a Claude Code skill for building on Claude Managed Agents, addresses this for both of its mock styles: the outbox mock, which writes payloads to files, and the custom-tool mock, which answers calls with stubbed results. Whichever one is used, the skill tells Claude to do two things.

First, it must tell the founder which mock it used and why. Second, it must write the swap-to-real route into NEXT-DIRECTIONS, covering three items:

- which MCP server to use
- which vault credential type is needed
- which gate applies

When Sofia returns, that written route tells her how to replace the mock with the real connector.